**Q: Zoom classic OAuth: scope for creating, editing and deleting webinars?**

A: Use `webinar:write` ("View and manage your webinars") or `webinar:write:admin` ("View and manage all user Webinars"). The partner-built Zoom plugin in Anthropic's knowledge-work-plugins repository has a classic OAuth scopes reference that associates both with Create a webinar, Update a webinar, Delete a webinar and Update webinar status. The same two scopes cover Create a webinar template and Create webinar's invite links. For live streams and live sessions, they also list Update a live stream, Update live stream status and Delete a live webinar message.